**The `tool_addition` example only has a server name. How does the API know where to connect or how to authenticate?**

From the request's `mcp_servers` list. When you add an MCP connector server mid-conversation in the Claude Messages API (beta, with `inline-tools-2026-09-15` and one `mcp-client` header), the URL and token live there and never in the `tool_addition` block. That block only names the server through `mcp_server_name`. In Python:

```python
mcp_servers=[
    {
        "type": "url",
        "url": "https://mcp.example.com/calendar",
        "name": "calendar",
        "authorization_token": "YOUR_TOKEN",
    },
]
```

The system message then refers to it with `{"type": "mcp_toolset", "mcp_server_name": "calendar"}`. Requests that use the MCP connector stay under the MCP connector's data retention terms.